**Q: Claude told me my ultrareview's session "wasn't found." Another time it said the review "was stopped." What's the difference?**

The two messages have different causes. An ultrareview (`/code-review ultra` in Claude Code, a research preview) runs as a cloud session on Anthropic's infrastructure, and Claude reports what happened to that session.

Claude says the review was stopped when the cloud session was stopped or archived on claude.ai before the review finished.

Claude says the session wasn't found in two situations: the cloud session was deleted, or you signed in to a different Claude account or organization after launching the review. In your case, check whether you changed sign-ins while the review was running.